**How to Build a Skill with skill-creator**

The skill-creator skill is itself a skill, and its job is to help people build other skills for Claude and iterate on them. These steps follow Anthropic's *Complete Guide to Building Skills for Claude*.

1. **Get skill-creator.** In Claude.ai it is available through the plugin directory. For Claude Code it is offered as a download.

2. **Know what you are building.** Anthropic's guide says that if you have an MCP server and know your top 2-3 workflows, you can build and test a functional skill in a single sitting, often in 15-30 minutes. The estimate is tied to those two conditions.

3. **Invoke it.** Fill in your use case and send a prompt such as:

```
Use the skill-creator skill to help me build a skill for [your use case]
```

4. **Let it draft the skill.** You describe what you want in natural language, and skill-creator generates a skill from that description. It writes a properly formatted SKILL.md file with frontmatter, and it proposes trigger phrases and a structure.

5. **Return with what went wrong.** After you have used the skill for real and run into edge cases or failures, the guide recommends taking those examples back to skill-creator. Its sample prompt for this step is:

```
Use the issues & solution identified in this chat to improve how the skill handles [specific edge case]
```

Step 5 can be repeated whenever use of the skill turns up another failure or edge case.